Unrequested additions are the tests, documentation, and small supporting files that Claude Sonnet 5.5 tends to write in a repository's own conventions while coding. They appear at every effort level and increase with higher effort, while the requested change remains close to what was asked. Most teams will welcome them. To limit output to the explicit request, put this paragraph alone in the system prompt; at `xhigh` and `max` effort it reduces the additions and makes changes smaller overall.

```text
When the work the user asked for is done and checked, stop and report. Don't add features, tests, files, docs, or refactors that weren't asked for. If you think one would help, mention it at the end instead of doing it.
```